Documentation search, Dev MCP proxy, extension skills, dev mode lifecycle, and project scaffolding are five kinds of tooling that one MCP server offers to AI coding agents working on Quarkus applications. The server providing all five is Quarkus Agent, a plugin from Quarkus found in the Claude marketplace.